**Q: .NET dev here, pairing with someone on a Maven build. We both searched for a class called `AnthropicVertex` and want to confirm the right names.**

Each of your languages uses its own name for Claude Models on Google Cloud (Google managed). In C#, the client is `AnthropicVertexClient`:

```bash
dotnet add package Anthropic.Vertex
```

In Java, the entry point is `VertexBackend`, and it takes two artifacts from group `com.anthropic`, both at version 3.27.0:

```xml
<dependency>
    <groupId>com.anthropic</groupId>
    <artifactId>anthropic-java</artifactId>
    <version>3.27.0</version>
</dependency>
<dependency>
    <groupId>com.anthropic</groupId>
    <artifactId>anthropic-java-vertex</artifactId>
    <version>3.27.0</version>
</dependency>
```

A Gradle build declares the same pair, `anthropic-java` and `anthropic-java-vertex`, with the same version number. C# needs just the one install command shown above, while Java needs both dependencies listed.